Data residency is the Claude Platform feature that controls location, and it does so through two separate controls. One is inference geo, which sets where model inference runs. The other is workspace geo, which sets where data is stored at rest. Each control covers its own kind of location.